**`connected` status for the GitHub MCP server**

`connected`, shown as the `status` for `github` in the `mcp_servers` array of the Claude Agent SDK's system init message, confirms that the token for the GitHub Model Context Protocol (MCP) server works. MCP servers give an agent external tools, and this one authenticates with a GitHub personal access token. One exception applies: if Claude Code has a cached tool list for the server, the status can read `pending` instead.